Three checks apply on every install when a community-built legal skill (a reusable workflow for Claude) comes in through one particular plugin: a security review, a license gate, and a freshness check. That plugin locates such skills in registries like Lawvable, reviews and installs them, and updates them. Anthropic, which regards it as the trust layer for the open ecosystem of legal skills, lists it as Legal Builder Hub.